**I expected the preserved thinking migration to only flag problems, like a linter. Does it change code, and how do I know a change helped?**

It goes further than flagging. `/claude-api preserved-thinking-migration`, from the `claude-api` skill in Claude Code, has a Fix step for prefix edits, meaning changes to the `system` prompt, `tools` or earlier messages that invalidate `thinking` blocks. It replaces each edit with the matching pattern from "Change tools or instructions without failing the prefix check", and it measures again after each replacement. The Report step then summarizes each cause, the change made for it, and the counts before and after. Measuring uses replays, which are real Messages API requests billed at the model's normal rates and sent after you approve the cost.